Tagging a chat or session does not guarantee that all of its spend is reported under the tag's value. A portion of the cost of every claude.ai Research run goes unlabeled, including runs in tagged chats. Some other usage has no value because the app did not pass the tag along with it. Claude Platform's Usage and Cost Analytics API, a beta that uses the header `analytics-usage-cost-2026-08-24`, places these amounts in rows whose `tags.claude_apps` value is `null`.